**Q: What if my complaint is about an argument with one of the MCP moderators? Wouldn't they end up judging their own case?**

They are not allowed to. SEP-2148 (MCP Contributor Ladder, created 2026-01-15) requires a Community Moderator in the Model Context Protocol project to recuse from any incident in which they are personally involved. Community Moderators are the people who normally do the initial triage and response for Code of Conduct reports, so this rule takes the involved person out of that step.

The incident goes to Core Maintainers, who handle it directly. For example, if a moderator was one of the parties in a heated Discord exchange that led to a report, Core Maintainers deal with that report.